Comparing five listings should take one round of lookups, but a property-valuation assistant on `claude-sonnet-5-5` fetches them one after another. Its developer has confirmed that all `tool_result` blocks (tool answers) go back in a single user message, so the Messages API history is well formed.

The next suspect is weak prompting. Claude 4 and later models make parallel tool calls, several tool requests in one reply, by default when a request benefits from multiple tools. Default prompting might still not be sufficient. The fix is the stronger system prompt:

```text
<use_parallel_tool_calls>
For maximum efficiency, whenever you perform multiple independent operations, invoke all relevant tools simultaneously rather than sequentially. Prioritize calling tools in parallel whenever possible. For example, when reading 3 files, run 3 tool calls in parallel to read all 3 files into context at the same time. When running multiple read-only commands like `ls` or `list_dir`, always run all of the commands in parallel. Err on the side of maximizing parallel tool calls rather than running too many tools sequentially.
</use_parallel_tool_calls>
```

Listing lookups are independent operations, which is the case this prompt targets.